`client.messages.create` handles typed JSON outputs in the Claude Ruby SDK. The model class, a subclass of `Anthropic::BaseModel`, is passed as `output_config: { format: ContactInfo }`. The SDK derives a JSON schema from the class, transforms it, and places the result in `message.parsed_output` as a typed Ruby object. This example uses Claude Opus 5.6.

```ruby
class ContactInfo < Anthropic::BaseModel
  required :name, String
  required :email, String
end

message = client.messages.create(
  model: Anthropic::Model::CLAUDE_OPUS_5_6,
  max_tokens: 1024,
  messages: [{ role: "user", content: "Extract: John Smith (john@example.com)" }],
  output_config: { format: ContactInfo }
)
puts message.parsed_output
```